**What's the quickest way to list, inspect and clean up Claude Managed Agents sessions? I'd rather not write app code for housekeeping.**

Use the `ant` CLI from a terminal. Listing, fetching, archiving and deleting sessions are ops and inspection calls, and they're typically made from the shell instead of from application code. The commands live under `beta:sessions`, with `$SID` standing for a session ID:

```sh
ant beta:sessions list --transform '{id,title,status,created_at}' --format jsonl
ant beta:sessions retrieve --session-id "$SID"
ant beta:sessions archive --session-id "$SID"
ant beta:sessions delete --session-id "$SID"
```

The list is paginated, and `retrieve` fetches a single session by ID. Be deliberate with the last two: archiving makes the session read-only and can't be reversed, and deleting permanently removes the session, event history, container and checkpoints.